**I append a screenshot to the final result of each batch, but this batch ends with `switch_tab`. Where does the image go?**

Put it on the last result that isn't from a tab-management call. In the Claude API's browser use tool (`browser_toolset_20260801`), a successful `switch_tab`, `new_tab`, `close_tab`, or `list_tabs` result must be exactly one `browser_state` block, which leaves no room for an image.

Attaching your own screenshot or accessibility tree as an extra content block is optional and saves a round trip. You don't need a screenshot after every call either: supported models such as `claude-opus-5-5` typically end a batch (several member calls in one turn) with `screenshot`, `read_page`, or `get_page_text`.